**Why did my Claude plugin publish without anyone reviewing it?**

*We're a small company on a Team plan. I expected an approval step after selecting Publish to org, and there wasn't one.*

Your organization's **Publishing** setting is most likely **Open**. On a Claude Team plan, that is the value unless an Owner has changed it. Under **Open**, a member's plugin is published to the organization's library without review. One check can still apply: where your organization scans what members publish, the plugin goes live only after the security scan passes. The approval step you expected belongs to a different value of the setting, **Requires review**, under which an Owner approves or denies each submission.